A `ProxyCommand` in your SSH config can succeed in a macOS or Linux terminal and fail in Claude Desktop. One cause is a missing environment variable: the command needs it, but your login shell doesn't export it when Desktop starts. Export that variable in a shell startup file, for example `~/.zshrc`. Then quit Claude Desktop and open it again.